**Isn't a model update global for an agent?**

*I was told the new model applies to the next session, so I assumed one update covers everything that uses the agent.*

There are exceptions. In Claude Managed Agents (beta), the update creates a new agent version, and three things stay on the old version until you move each of them:

- version pins that you use when creating sessions
- scheduled deployments
- other agents that list this agent

Code that overrides the model at session creation needs its own edit: set the new model and its settings there too. Also, updating a listing agent gives that agent a new version, so repeat the check for it. Sessions that already exist can't change their model at all, so new work needs a new session.